**Joining Versus Starting a Zoom Meeting in React Native: A Comparison**

An app built with `@zoom/meetingsdk-react-native`, the React Native wrapper for the Zoom Meeting SDK, can either join a meeting or start one as host. The `zoom-meeting-sdk-react-native` skill in the Zoom plugin for Claude documents a separate pattern for each case.

| | Join | Host start |
|---|---|---|
| What the pattern uses | A JWT, a `meetingNumber` and a password | A ZAK token, passed as `zoomAccessToken` |
| Example document | `examples/join-meeting-pattern.md` | `examples/start-meeting-pattern.md` |
| Trigger phrase that names it | "join meeting in react native" | "start meeting with zak" |

Those two phrases sit among six triggers in the skill's front matter. The other four are "react native meeting sdk", "zoom react native", "meetingsdk-react-native" and "zoom mobile sdk wrapper". The same front matter sets `user-invocable: false`.

On credentials, the skill gives a firm instruction in its critical notes: "Keep JWT generation on backend, never embed SDK secret in app." The JWT that the join pattern needs is therefore produced on the backend, and the SDK secret stays out of the mobile app.

For auth flow and token management, the React Native skill refers to the related `zoom-oauth` skill. It also points to `zoom-meeting-sdk`, its parent Meeting SDK hub, and to `zoom-general`, which handles cross-product architecture decisions.